Checking whether a police report was filed does not require an insurer's underwriting manual, so the request that answers that question can go without it. A November 2026 Claude Cookbook demo on latency followed this reasoning: Opus 5.5, which decided the claim, held the manual, while the Haiku 5.5 requests doing fact lookups saw only the claim record and their question. The general advice for speeding up an agent on the Claude API is to split off independent lookups or checks, send each with minimal context, and run them together. These separate, narrowly scoped requests are subagents.